The token counting endpoint and the response `usage` object answer the same question at different moments for Claude's `computer_toolset_20260801` (computer use) and `browser_toolset_20260801` (browser use). The endpoint gives an estimate of input tokens ahead of sending a request. The `usage` object gives the exact count once the request has run. Both are more specific to a given request than the rounded defaults of about 4,500 and about 6,600 tokens.